Sam, writing a built-in Claude Code plugin, tries to record the full text of an error message along with 25 other details in one analytics entry. Nothing gets queued.

Claude Code's `telemetry` mod lets nothing free-form reach a row. An event name, a feature name and a `reason` must be snake_case tokens. A property's value must be one of three kinds: a finite number, a boolean, or a Choice, which is a string named together with the list it is chosen from. An entry can hold at most 20 properties. These value rules and the limit apply to `$.telemetry.log` and `$.telemetry.mark` alike.

An entry that breaks a rule is refused before anything is queued, and the caller's promise rejects naming the reason. Sam can replace the message with a Choice and trim the entry to 20 properties.